Three situations call for troubleshooting a discounted cash flow (DCF) model built with the dcf-model skill: recalc.py reports errors, the valuation comes out looking unreasonable, or the case selector used to switch scenarios does not work properly. Any one of them is enough. For these cases, the model-builder agent plugin in Anthropic's anthropics/financial-services GitHub repository ships a file inside that skill called TROUBLESHOOTING.md, the DCF Model Troubleshooting Guide.